Claude for Android can delete multiple conversations at once for users of consumer products such as Claude Free and Claude Pro. The user opens the side menu and taps "Chats," "All chats," or "View all"; if none of these appears, the user taps "Search." Touching and holding a conversation selects it, and tapping other conversations adds them to the selection. The user then taps the trash icon and taps "Delete" in the confirmation prompt.